# Decision guide: does this Claude Agent SDK change apply on my provider?

Some releases of the Claude Agent SDK for TypeScript changed behavior on particular cloud platforms only. Find your platform before assuming that a change affects you.

**Claude Models on Google Cloud (Anthropic managed).** Fast mode arrived here in version 0.3.352. A session that passes `fastMode` in `settings` runs fast and pays the fast mode price. Fable has an extra condition: the session runs fast on Fable only if it starts or resumes on that model.

**Google Cloud's Agent Platform.** Version 0.3.354 changed sessions that pass `fastMode` in `settings` to run fast on Opus 5.6, the new default, and to bill at the fast mode price. If your settings object already carries `fastMode`, decide before upgrading whether you want that price.

**Bedrock, Vertex or Foundry.** Version 0.3.347 added MCP tasks on these three platforms. It also added them for sessions with telemetry off and for subagents. The session must have `CLAUDE_AUTO_BACKGROUND_TASKS=1` set and must use streaming input.

**Any provider.** The change to the `auto` permission mode in 0.3.353 has no platform condition. On every provider, that mode shows Claude the block rules from settings together with the `disallowedTools` patterns, with the aim that Claude runs into them less often.

When one `settings` object is shared across deployments, `fastMode` is the entry to review first, because both Google Cloud changes tie it to the fast mode price.